The Messages API and Claude Managed Agents each have their own mechanism for mid-conversation system messages, which are system instructions added after a conversation has started. In the Messages API, the developer appends a message whose `role` is `"system"` to `messages`, placed where the instruction should start to apply. In Managed Agents, the developer sends a `system.message` event, which applies to that turn and to all later turns. Editing the agent's own `system` field is not an alternative there, because that field cannot change during a session.